Six failure reasons can be reported when a video subscription fails for an element in a Zoom Windows Meeting SDK Custom UI app. Three begin with `HasSubscribe`: `HasSubscribe1080POr720`, `HasSubscribeTwo720P` and `HasSubscribeExceededLimit`. The remaining three are `ViewOnly`, `NotInMeeting` and `TooFrequentCall`. The Zoom plugin's Virtual Method Implementation Guide gives these as the values of `ZoomSDKVideoSubscribeFailReason`, which reaches the app as the `fail_reason` parameter of the callback `onSubscribeUserFail`.